Users of the Website Auditor plugin on the Claude marketplace need a subscription to audit their own sites, and they can ask the plugin where they stand. Any valid key is enough for this lookup, according to the listing. The tool that reports a user's standing is named `check_upgrade_status`.